Priya runs IT for a logistics company whose finance team already pays for cloud services through one AWS account. Staff want Claude as a desktop app, and she would like that usage charged to the same AWS account.

Claude Platform on AWS fits this arrangement. It is the Claude API, run by Anthropic, with billing handled through the customer's AWS account. If her organization has a Claude Platform on AWS workspace, Priya can point Claude Desktop on 3P (Claude Desktop configured with a third-party inference provider) at that workspace.

Anthropic is still the operator, even though the charges come through AWS. Her users' conversations go to Anthropic and fall under Anthropic's Commercial Terms of Service. To connect the app, she picks one of four authentication methods: AWS sign-in, an AWS profile, an API key, or a helper script.